Tomás, a build engineer, configured Claude Code so that Claude is sent back to work whenever the compile check fails. One afternoon he finds that a turn ended with the check still failing, and he assumes his script is broken.

It may be working as designed. His setup is a `Stop` hook, a script that Claude Code runs when Claude tries to end its turn and that blocks the stop by exiting with code 2. That enforcement has a cap. If the hook blocks eight stops in a row with no tool call between them, Claude Code overrides the next block and ends the turn.

Tomás can look back through the session for that pattern: eight consecutive blocks with no tool call in between. If he wants Claude Code to allow more consecutive blocks before it overrides one, he sets `CLAUDE_CODE_STOP_HOOK_BLOCK_CAP` to raise the cap.